**Briefing: the checks that stand before a matter is closed**

The `/matter-close` skill in the litigation-legal plugin of Anthropic's claude-for-legal repository puts checks in front of closing a litigation matter.

**The conflicts gate.** This check is described as unbypassable. Claude is directed to search the matter log, `_log.yaml`, for the matter's slug (its identifier) and to refuse if it is absent. The refusal begins: "I don't see [matter slug] in the matter log. Nothing to close — either the slug is wrong or the matter was never intaken through `/litigation-legal:matter-intake`." It adds that a matter never intaken has no row to update and no file structure to close.

**The role check.** Closing is the skill's consequential act, because the matter is archived and active tracking ends. Beforehand, Claude is to read `## Who's using this` in the plugin's `CLAUDE.md`. If the role there is Non-lawyer, Claude explains that closing stops active tracking, may affect any associated legal hold (with `/legal-hold --release` run separately if appropriate), and sets the final record the company relies on. It then asks whether the user has reviewed the closure with an attorney.

**The attorney brief.** If the answer is no, Claude is to produce a one-page summary to take to an attorney. It covers the matter, the resolution type and terms, final exposure against initial exposure, reserve accuracy, related matters or appeals still live, what could go wrong with premature closure, and what to ask. For finding a legal professional, the skill names the professional regulator's referral service as the fastest starting point, such as the state bar in the US or the SRA/Bar Standards Board in England & Wales.

**The explicit yes.** The skill forbids writing the close fields or appending the close entry until the user has given one.